A help-desk bot for a hotel chain looks up policy articles and hands them to Claude to answer guests. Its developer wrote one helper that turns any text into a vector, and it treats guest questions and stored articles exactly alike.

This pattern of retrieving text for a model is RAG (retrieval-augmented generation). The vectors here are Voyage AI embeddings, as Anthropic has no embedding model. For every retrieval task, Voyage AI's `input_type` parameter should be set: `"query"` for the question and `"document"` for the content being searched. It should not be omitted or set to `None`. Declaring the type can create better dense vector representations, which can improve retrieval quality.

With the `voyageai` Python package:

```python
import voyageai

vo = voyageai.Client()
docs = vo.embed(["Checkout is at noon."], model="voyage-4", input_type="document")
q = vo.embed(["When must I leave?"], model="voyage-4", input_type="query")
```